Reopening is what happens to a resolved row 10 placeholder when its attestation returns. In the Compliance API's daily Security posture check, this placeholder fills in for a missing activity behind an attestation that the endpoint's response shows, and it is resolved after two runs in a row without that attestation. Should the attestation show in the response again, you reopen the same placeholder, which is keyed on the control and `attested_at`.